**A crash on the first content block**

A meeting-minutes service reads the first item of `content` from every reply and sometimes crashes because the list is empty. On other occasions a long job ends in an error, and the developer searches it for something to continue from.

Both cases are expected with Resumable Messages (beta, header `resumption-2026-10-08`) when the Claude SDK resumes automatically.

A turn that reaches the limit the developer set, or that has no resumption token, is returned as it is. Any incomplete block sits in `incomplete_content`, and `content` can be empty, so the code should check for an empty list and look in `incomplete_content` for the partial block.

A failed resuming request is different. The call returns that request's error and no token, so nothing can be resumed and the service must start the turn again.